**Plugins in Claude**

A plugin is an installable package that bundles skills (instructions for a task) with connectors (access to tools and data). It can be distributed to specific teams or to the whole organization. In a finance example, a team member asks Claude to reconcile the December cash account. With the Finance plugin installed, Claude loads the reconciliation skill, and the data-warehouse connector retrieves the trial balance and transactions. The connector feeds data, the skill directs Claude, and the plugin delivers both.